A film festival's developer shortened the wait for prompt screening and now worries that large submission packets uploaded to Claude will run out of time under the same clock.

They won't share it. File checks (beta) in Claude Enterprise's Inference hooks have a separate **File verdict timeout (ms)**, which ranges from 1 to 10,000ms and defaults to 10,000ms. It spans the entire exchange with the AI security server, including sending the file frame that describes the upload, and a slower verdict counts as an unreachable server. He can set it, along with **Largest file size (MB)**, under **Check files** even while that switch is off. Either edit is saved by clicking **Save changes** or pressing Enter, and **Discard** drops it.